Twelve developers at a logistics company each explain the house button styles and layout rules to Claude in their own words, and the head of design wants those decisions written down once. Skills, documents of instructions and domain knowledge that Claude loads on demand, are customizable for this purpose. Anthropic's November 12, 2025 article "Improving frontend design through Skills" says that teams can create their own and define the exact primitives to bake in, whether a company's design system, specific component patterns or industry-specific UI conventions. According to Anthropic, encoding those decisions into a Skill turns them into a reusable asset that the entire development team can use. The Skill becomes organizational knowledge that persists and scales, keeping quality consistent across projects. For creating frontend skills, the article directs readers to skill-creator.